**Seeing what each member did on one day**

An administrator who wants per-person Claude usage for a particular day needs one row of activity metrics per user. The Claude API supplies that list sorted by email address, with cursor-based pagination for results that span several pages. The request is `GET /v1/organizations/analytics/users`, named List User Activity, and it belongs to the beta organization analytics API. It works for Claude Enterprise organizations whose API key carries the `read:analytics` scope.